**Q: I assume that when the root-cause-capa skill in Claude for Manufacturing removes "cost" from a customer 8D, that includes rework hours and not only dollar figures. Is that right?**

Yes. In the redaction pass of that skill, part of Anthropic's Claude for Manufacturing plugin, cost covers scrap value, rework hours, internal rates and the financial impact of the escape. All of these come out of the customer-facing 8D, the corrective-action report the customer receives. One worked example changes "480 parts, $18,400 at standard cost" to "480 parts".

A separate category, internal process detail, is removed as well. It covers machine capability, cycle times, yields, and supplier pricing and terms. Supplier pricing therefore falls under process detail rather than under cost.